**Why `helm uninstall` has no place in a reinstall retry**

`helm uninstall` removes the network policies of self-hosted Claude Managed Agents sandboxes, which a sandbox chart reinstall is meant to keep. Running it after a failed `helm install` therefore destroys something the recovery would have preserved. Leave the command out: correct whatever made the install fail, then run the whole reinstall step again, from deleting sandbox templates and warm pools through restarting the deployments.